**How do I get a list of all my vaults through the Claude API?**

*I'm just getting started with Managed Agents and want to see which vaults exist. Is there an endpoint for that?*

Yes. The Claude API has a beta endpoint named List Vaults, which you call with `GET /v1/vaults`. It returns vaults as `BetaManagedAgentsVault` objects inside a `data` array.

The result is paginated, so a single call gives you one page of vaults, which may not be the full set. Alongside `data`, the response carries a `next_page` token for requesting the following page, and that token is null once nothing remains. The example request for this endpoint sends the beta header `anthropic-beta: managed-agents-2026-04-01`.